**Q: How do I add a new version of an organization plugin from Rust, and see which versions exist?**

Use `client.beta().organization().plugins().versions()`, a beta accessor in the Anthropic Rust SDK. Three of its methods cover this:

- `create(VersionCreateParams)` sends `POST /v1/organizations/plugins/{plugin_id}/versions` and returns a `BetaPluginVersion`.
- `retrieve(VersionRetrieveParams)` sends `GET /v1/organizations/plugins/{plugin_id}/versions/{version}` and also returns a `BetaPluginVersion`.
- `list(VersionListParams)` sends `GET /v1/organizations/plugins/{plugin_id}/versions` and returns `Page<BetaPluginVersion>`.

Creating and listing share one path, identified by `plugin_id`, and differ only in the HTTP verb. Retrieving a single version adds the `version` segment to that path.

```rust
// params: VersionCreateParams
client.beta().organization().plugins().versions().create(params).await
```